An agent halts halfway through a review because its session's $25.00 cap ran out, and you decide that the review deserves up to $40.00. In the Claude Managed Agents beta (`managed-agents-2026-04-01`), the same session can continue. Post the body below to `/v1/sessions/$SESSION_ID`, with the amount in cents and above the list cost spent so far. When the update is accepted, work resumes from the pause known as `budget_reached`.

```json
{ "budget": { "type": "limit", "max_list_cost": { "amount": "4000", "currency": "USD" } } }
```